**Keeping Foundry settings out of the code**

An administrator hands Grace three things for her Ruby service: a Microsoft Foundry resource name, an API key and the name of a Claude deployment. She wants staging and production to use different values without editing code.

`Anthropic::FoundryClient`, the Anthropic Ruby SDK's client for Claude in Microsoft Foundry, takes the first two as constructor arguments, and each has an environment default. `resource` falls back to `ENV["ANTHROPIC_FOUNDRY_RESOURCE"]`, and `api_key` falls back to `ENV["ANTHROPIC_FOUNDRY_API_KEY"]`.

```ruby
anthropic = Anthropic::FoundryClient.new(
  resource: "example-resource",
  api_key: "my-foundry-api-key"
)

message = anthropic.messages.create(
  model: "claude-sonnet-5-6", # the name of your deployment
  max_tokens: 1024,
  messages: [{role: "user", content: "Hello, Claude"}]
)
```

Grace sets both variables per environment and drops the two arguments. The third item belongs in `model`, which on Foundry is the name of her deployment.